`errors.jsonl` is the sidecar file in which an eval runner from the `/claude-api build-eval` workflow logs attempts that never produced a scorable output from the Claude app under test. It covers an API error after retries, a tool exception, a wall-clock ceiling (the hard limit on total time per case), a grader crash and a served-model mismatch. Each failed attempt gets one line holding its failure class, its retry count, and `model` and `usage` if the call completed. The eval report displays each variant's error count beside its case count.